# Questions about feedback settings in Claude Code

**What controls how often the session quality survey appears?**
The `feedbackSurveyRate` setting. It is a number from `0` to `1` that gives the probability of the survey showing up once a session is eligible for it. This example sets the probability to 0.05:

```json
{
  "feedbackSurveyRate": 0.05
}
```

**Where can the key go?**
In any settings file: `~/.claude/settings.json`, `.claude/settings.json`, `.claude/settings.local.json`, or the managed settings that an organization deploys.

**How do I stop the survey?**
Set the rate to `0` and the survey does not appear. To turn it off for one session only, set the environment variable `CLAUDE_CODE_DISABLE_FEEDBACK_SURVEY` to `1`, which takes effect whatever rate the settings key holds.

**Which rate applies if I set nothing?**
Claude Code uses the rate that Anthropic sets remotely. Amazon Bedrock, Google Cloud's Agent Platform and Microsoft Foundry receive no remote configuration, so sessions there fall back to the built-in rate of `0.005`.

**Does the VS Code extension need its own value?**
No separate value is needed, since the survey in the VS Code extension follows the same rate.

**An older configuration mentions `feedbackDrafts`. Is it still a setting?**
It is not. `feedbackDrafts` was removed on December 7, 2026, and Claude-drafted feedback was removed with it.